Amara has created an Ed25519 signing key in Google KMS for her veterinary clinic's Model Context Protocol (MCP) server. With no key file on her laptop, she wonders where to get the value for her domain's DNS entry.

For DNS authentication with the official MCP Registry (currently in preview), the `mcp-publisher` CLI shows it during a first login attempt. With Application Default Credentials enabled through `gcloud auth application-default login` and her variables set, she runs:

```bash
mcp-publisher login dns google-kms --domain="${MY_DOMAIN}" --resource="projects/${MY_PROJECT}/locations/global/keyRings/${MY_KEYRING}/cryptoKeys/${MY_KEY_NAME}/cryptoKeyVersions/1"
```

The output includes the public key as an "Expected proof record":

```text
${MY_DOMAIN}. IN TXT "v=MCPv1; k=ed25519; p=${PUBLIC_KEY}"
```

Amara copies that TXT record to the apex of her domain using her DNS provider's control panel. Propagation may take several minutes, after which the same command logs her in.